When `axt-verify` returns `1`, verification of the Access Transparency transparency log (beta) has failed. Keep the state file and the output, and report the result to your Anthropic account representative or Anthropic support (support.claude.com) as a security finding rather than a transient error. One pattern needs a check first: if every new event fails because its inclusion proof does not reproduce the signed root hash, rule out a release that does not rebuild the log's newest leaf version.